Every project has its own habits for describing a change, and Dmitri, a contractor who just joined a data team, hasn't learned this team's yet. He worries that his descriptions will look out of place in the history.

The Commit Commands Plugin README recommends letting Claude draft the messages, because "The commit message analysis learns from your repo's style". When Dmitri runs `/commit` in Claude Code, Claude reviews the staged and unstaged changes, examines recent commit messages to match the repository's style, drafts a message, stages the relevant files and creates the commit.

A second tip in the same README sets a condition on that convenience: "Always review the commit message and changes before pushing". So Dmitri reads the drafted message, checks that it describes his change accurately, looks over the changes themselves, and pushes only after that review.